**I'm new to this. What does Claude Science actually give me, and do I have to write the analysis code myself?**

Claude writes the code for you. Claude Science adds two things to Claude: plugins and interactive viewers. A plugin is a package of skills, connectors, and commands that you add to Claude as one unit.

The work takes place in a chat. Claude writes code to analyze your data and runs it, and you then explore the results in the interactive viewers. Claude can make mistakes, so check any result yourself before you rely on it.